Exhibit labels at a science museum are drafted by one Claude assistant, written for adult visitors. A curator now asks for a single batch aimed at eight-year-olds. The Go developer's plan is to edit the shared instructions, run the batch and change them back before anyone else notices.

Claude Managed Agents offers a cleaner route. `Model`, `System` and `Tools` are set on the agent object, which is the persistent definition that sessions refer to. A session can override those settings by using the `agent_with_overrides` form of its `agent` parameter, and the override applies to that session only.

The developer starts the children's batch with a replacement system prompt in `agent_with_overrides`, while every other session keeps the adult wording from the agent. The agent must already exist. The exact Go field for this form should be looked up in the Go SDK repository, not guessed from cURL or another language's SDK.